Clicking through portal pages and jotting settings on a notepad is how the developer of a veterinary triage-note tool has been judging whether an Azure vault is ready to hold a key for Claude. Some values are still missing from the notepad.

A single command collects them. When setting up a customer-managed encryption key (CMEK) for Claude on Azure Key Vault, run this vault check first, in the Azure CLI or Cloud Shell:

```bash
az keyvault show --name <your-vault-name> \
  --query "{sku:properties.sku.name, rbac:properties.enableRbacAuthorization, purge:properties.enablePurgeProtection, pub:properties.publicNetworkAccess, net:properties.networkAcls.defaultAction, ipRules:properties.networkAcls.ipRules, uri:properties.vaultUri, tenantId:properties.tenantId}"
```

The output shows the vault's SKU, RBAC authorization, purge protection and network settings, which each have required values for CMEK. Two fields should be copied and kept: `uri`, which is the vault URI, and `tenantId`. Whoever adds the key in Claude needs both, along with the key name.